**A test suite expects the same error text everywhere**

Writing negative tests for a shipping insurer's Claude Compliance API client, a QA engineer sends a junk `after_id` to several endpoints and asserts one message. Some assertions fail, because the wording depends on the endpoint.

`after_id` and `before_id` are pagination cursors, which mark a position in a list. On the Activity Feed, a value that is neither an API-issued cursor nor a well-formed activity ID is echoed back:

```text
Invalid activity_id format: 'activity_invalid123'
```

On the chat and chat message endpoints, an undecodable value produces a message that names the parameter:

```text
Invalid pagination cursor for 'after_id'
```

Both responses are a 400 with type `invalid_request_error`. The tests should assert on that status and `error.type`, which are part of the API contract, while messages might be reworded over time.